**A tutorial told me the official Claude Code plugin catalog is added as `marketplace.anthropic.com`. That was rejected, and so was plain `claude-plugins-official`. What's the real address?**

The tutorial's value doesn't work: a bare hostname like `marketplace.anthropic.com` isn't a valid marketplace source in Claude Code, and neither is a bare name like `claude-plugins-official`. Use the GitHub shorthand in a session:

```text
/plugin marketplace add anthropics/claude-plugins-official
```

The clone URL works too:

```text
/plugin marketplace add https://github.com/anthropics/claude-plugins-official.git
```

Whichever you pick, run `/plugin marketplace list` afterward to see the official marketplace listed.